Deleting a stale note, or keeping it for a later session, is up to the application that stores it. Claude merely asks for file operations; the developer's handler runs them against storage the developer controls and returns a `tool_result` block. Control over data retention follows from this client-side arrangement, which is the detail given alongside the zero data retention (ZDR) status of the Claude memory tool. That status is eligible, with restrictions for Covered Models.